**Protecting reference memory from prompt injection**

For each memory store you attach to a Claude Managed Agents session, ask whether the agent actually has to change it. Reference material and shared lookups only need to be read, and leaving them writable lets a successful prompt injection plant content that later sessions treat as trusted. Memory stores (beta, persistent document collections) are writable by default, so the restriction must be requested. Set `access` to `read_only`, as in this Python call:

```python
session = client.beta.sessions.create(
    agent=agent.id,
    environment_id=environment.id,
    resources=[
        {
            "type": "memory_store",
            "memory_store_id": store.id,
            "access": "read_only",
        }
    ],
)
```